A startup's first lawyer set up her team's positions only for buying software. Now the company is selling its own subscription product, and she asks for a review of a customer contract. The review stops instead of going ahead.

This is what the saas-msa-review skill prescribes. The skill, part of the commercial-legal plugin in Anthropic's claude-for-legal repository, has Claude read the playbook section that matches the company's side of the deal, sales-side or purchasing-side. If that matching side is `[Not configured]`, Claude is told to stop and have the user run this command before the review can proceed:

```
/commercial-legal:cold-start-interview --side <side>
```

The cold-start interview is how the plugin learns a team's playbook positions. She runs it for the unconfigured side, and then the SaaS review can proceed.